**I like using the `ant` command-line tool for quick tests. Can I point it at Claude on Amazon Bedrock?**

You can, with the latest version of `ant`. Give it a Bedrock region in either of two ways: set the `ANTHROPIC_BEDROCK_REGION` environment variable or pass the `--bedrock-region` flag. The CLI then sends the request to Bedrock's `bedrock-runtime` endpoint. This example calls Claude Opus 5.6 in `us-west-2`:

```bash
ANTHROPIC_BEDROCK_REGION=us-west-2 ant messages create \
  --model global.anthropic.claude-opus-5-6 \
  --max-tokens 1024 \
  --message '{role: user, content: "Hello, world"}'
```

The `--model` value is a Bedrock inference profile ID, meaning a routing prefix plus the base model ID. Some other settings, `ANTHROPIC_API_KEY` among them, take precedence over the region, so leave those unset.